"Treat that answer as done" is shorthand for two sentences that a chat system prompt written for Claude Opus 5.5 may include. They direct the model to regard an earlier answer as finished and to concentrate its thinking on the new message. At `high` effort in Anthropic's testing, Claude Fable 5.2 thought less on follow-up questions under these lines and became far less likely to mention mistakes in its earlier answers. Omit them where continued re-examination matters. In other cases, first test whether the model still reports its own mistakes.